# Worked example: one request through the Claude Tag gateway sample

Suppose an organization runs the code from `anthropics/claude-tag-wif-gateway-sample` at `https://gateway.example.com`, and a Claude Tag agent needs a downstream service that the gateway maps. The request passes through these stages.

**Arrival.** Anthropic calls the registered endpoint directly. The `Authorization` header holds a Claude Tag identity token as a bearer token.

**Validation.** The gateway checks the token's signature, matches its issuer exactly against the accepted issuers, confirms the registered audience and tests expiry. These four checks live in `gateway/auth.py` and `gateway/jwks.py`. If any of them fails, the caller receives a generic 401. The Claude Tag documentation lists one more check, on the token's subject, which the mapping stage handles.

**Mapping.** A config file turns the verified claims into a principal, meaning an identity in the organization's own system. An exact match on the token subject is the preferred method. The sample also offers an optional organization-wide mapping by subject prefix and shows a `slack_channel_id`-based mapping as an alternative.

**Logging.** The authorization decision is written as one JSON line that includes the verified subject. The token is never logged. If this is the agent's first request, the operator can now read its full subject from the log, and should copy it into the config only if it starts with the organization's Subject prefix.

**Proxying.** Because the path has the form `/services/{name}/...`, the gateway passes the request to the mapped service and injects a credential read from an environment variable. The downstream service never receives the Claude Tag token.